A developer who searches the Model Context Protocol (MCP) for a schema or wire format for cross-call state identifiers under the sessionless design will find that the proposal defines none. An identifier such as a `basket_id` returned by a `create_basket()` tool comes from how the server's tools are designed, not from a protocol construct. The protocol-level change is that sessions are removed, which leaves such identifiers as the means of carrying state between calls. SEP-2567, created 2026-03-11, calls them explicit state handles.